**When Claude stops responding after a workspace disconnect**

Disconnecting a Slack workspace from Claude Tag, an action an Owner takes, affects channels and direct messages at different times. In channels, Claude stops responding immediately. One-to-one direct messages keep working on each member's own Claude account until the deletion removes that member's account link, which is the link between their Slack account and their Claude account.